# A field name that changes between languages

A greenhouse operator has Claude look at a web dashboard of temperature charts. The developer is moving the screen-capture code from Python to TypeScript and copies the field names over unchanged.

One name needs editing. In the browser toolset class, in beta in both SDKs, a driver's `screenshot` member returns a `BetaScreenshotResult`. Its image type field is `media_type` in Python and `mediaType` in TypeScript. Anthropic's example driver sets it to `"image/png"` and places base64-encoded PNG content in `data`, which is spelled the same in both languages.

The Python method body, where `backend` is your own browser automation wrapper:

```python
data = self.backend.png_base64(input.tab_id)
return BetaScreenshotResult(data=data, media_type="image/png")
```

The TypeScript version:

```typescript
return { data: await this.backend.pngBase64(input.tab_id), mediaType: "image/png" };
```

`input` is a `BetaBrowserScreenshotInput`, and its `tab_id` keeps the underscore in both examples.